The 3-statement-model skill is a file in Anthropic's GitHub repository anthropics/financial-services, at `plugins/agent-plugins/model-builder/skills/3-statement-model/SKILL.md`. It completes and populates integrated financial model templates, keeping proper linkages between the Income Statement (IS), Balance Sheet (BS) and Cash Flow Statement (CF). Its triggers are requests to fill in, complete or populate a 3-statement model template, and these include a partially filled IS/BS/CF framework.